To compare latency settings for a Claude API workload, several combinations of model, effort and thinking are given identical tasks and run interleaved, and the current setup is included every time as the baseline. One such round is what a measured latency search terms a pass. When the round spans every task in the eval apart from those set aside, it is termed a full pass.